**Q: With Unified Claude turned on, if I just start typing on Claude Desktop's home screen, is that a chat or a task? My machine can't run the virtual machine, so I figured it's a chat.**

It depends on your version. In Claude Desktop on third-party (3P) with Unified Claude on, a conversation started from the home screen is a task on every device that can run tasks. From Claude Desktop 20.3155.0, that includes devices that can't run Claude's virtual machine, so on that version or later your home-screen conversation is a task. From Claude Desktop 20.10192.0, it also includes Windows devices with the legacy `.exe` install. The difference matters for automatic deletion, because `taskSessionRetentionDays` is the key that covers such a conversation.